Two routes take a company from one Claude Enterprise organization to two, and they differ in cost. The expensive route is separating people who were consolidated too far into one organization, which means a full rebuild and disruption for those affected, since nothing crosses the boundary around an organization's members, groups, settings, and data. The cheaper route is adding a separate second organization at a later date.